A training center has twenty classroom computers, and Helen, who maintains them, would rather push one file to every machine than have each trainee log in to Google. The center pays for Claude Models on Google Cloud (Anthropic managed), the Claude API that Anthropic operates and Google Cloud bills.

Claude Desktop on 3P (19.9903.0 or later) has a credentials file method for this. Helen places a Google credentials JSON file, such as a service account key, at the same absolute path on each computer. In the app's configuration window she selects **Cloud vendor profile** as the **Credential kind** and enters that path in **GCP credentials file path**. The service account needs the `roles/claude.user` role on the project.

One risk comes with this choice. A service account key is a long-lived secret, and anyone able to read the file can act as that service account.